During a virtual class, Ms. Okafor's custom Zoom App shows a "Quiz time" border around the meeting view, and she wants it gone as soon as the quiz ends. The colleague who wrote the app has to know how to point at that one picture later.

In the Zoom Apps SDK Layers API, `drawImage()` returns `{ imageId: string }`. The Layers API reference in the partner-built Zoom plugin, kept in Anthropic's knowledge-work-plugins repository, says to pass that ID to `clearImage()` to remove the image. The app therefore stores the returned value when it draws the border:

```javascript
const { imageId } = await zoomSdk.drawImage({
  imageData,
  x: 0, y: 0,
  zIndex: 0
});

// when the quiz ends
await zoomSdk.clearImage({ imageId });
```

The same ID is needed to move or resize the border, because the Layers API has no in-place update and an element is always cleared and then redrawn.